A paralegal at a trade association is asked to set up one place where new federal rules show up with their comment deadlines, and she does not want to start with a dozen agency sites. The Regulatory Source Catalog in the regulatory-legal plugin of Anthropic's claude-for-legal repository, which lists feeds for the reg-feed-watcher skill, points her to the Federal Register API:

```
https://www.federalregister.gov/api/v1/documents.json
```

It is a JSON API that needs no authentication. It covers all federal rules, proposed rules, notices and presidential documents, and it returns the abstract, effective date, comment deadline and citation. The catalog marks it "**Use this first**" because most federal agency documents flow through it. The catalog's URLs were verified as of May 2026.